A pharmacy chain's staff-training portal has a Python back end and a C# kiosk client, and both ask the Claude API for its model list with a beta feature switched on. After the move to SDKs built for API version `2026-10-21`, the ordinary Models methods have no place to put the beta name.

A beta name travels in the `anthropic-beta` header. For listing or retrieving models, that header is now set through the beta Models namespace, which has the same methods:

| Language | Namespace |
|---|---|
| Python, TypeScript, Ruby | `client.beta.models` |
| C#, Go | `client.Beta.Models` |
| Java | `client.beta().models()` |
| PHP | `$client->beta->models` |

The non-beta methods no longer accept `betas`, which was spelled `Betas` in C# and Go and `.addBeta()` in Java. The portal therefore calls `client.beta.models` from Python and `client.Beta.Models` from the kiosk.